**Decision guide: does a bigger context window remove the need for context management?**

A long-running agent that keeps every tool result runs into trouble on both small and large context windows, but the trouble takes different forms. The Claude Cookbook's context engineering notebook (March 20, 2026) examined one unmanaged research run under two window sizes.

| | 200K-token window | 1M-token window |
|---|---|---|
| Models | Earlier Claude models, which cap at 200K | Claude Sonnet 4.6, Claude Opus 4.6 |
| Outcome | Same trajectory until 200K is crossed, then a hard stop | The task completes |
| Symptom | The API rejects the next request | Context rot and growing prefill latency |

**If your model caps at 200K tokens,** the limit is a wall. Once context exceeds it, the API refuses the next request, and an agent with no context management halts in the middle of its task.

**If your model offers 1M tokens,** a run of this size finishes, and two quieter costs remain. The first is context rot, meaning that recall of deeply buried details gets worse as the window fills, although the text is still technically there. The second is prefill latency, the delay from processing the context that a turn carries. It scales with context length, so an agent that lets tool results pile up pays to process the entire accumulation on each turn.

A move from 200K to 1M therefore addresses the rejection for a workload like this one and leaves recall and latency as open problems. The notebook covers three strategies with first-party API support for using the window more efficiently: compaction summarizes the context, tool-result clearing drops old re-fetchable results while keeping the record of the call, and memory stores notes in persistent external storage.